**I've used Make for years and like seeing my automations laid out visually. My understanding is that anything I build through the Claude plugin still shows up in Make, where I can edit it myself. Is that right?**

That matches what the Make plugin's listing in the Claude marketplace says. In its words, "Everything stays visible in Make's visual landscape, so you can inspect and change it anytime." An automation or AI Agent built from Claude therefore remains something you can look at in Make, check over and modify whenever you choose.